Before handing out access to a team of field inspectors, an organization owner wants to see what levels of access are on offer. She has been guessing from what other members already hold, and she wonders whether she could define a level just for her team.

In Claude for Government, those levels are seat tiers: a member's seat tier decides which models they can use and how much. The **Tiers** page lists the seat tiers available to her organization, so she can review them before assigning one from the **Seat tier** dropdown on **Users**.

Creating a new tier depends on the tenant, the agency-wide deployment that holds the organizations. The tenant can let an organization create its own tiers, so her ability to add one rests on that permission.